Balancing how much a scheduled review costs against how capable the reviewing model is comes down to one setting in the Claude Cookbook's scheduled repository reviewer, a Claude Agent SDK recipe in Python. The recipe pins its model so that any switch happens on purpose. To move toward lower cost or toward more capability, replace the alias held in `MODEL`.